`SYSTEM_PROMPT_DYNAMIC_BOUNDARY` is a constant exported by the TypeScript Agent SDK. Placed in an array of strings passed as `systemPrompt`, it sits between the static part of a custom prompt and the per-request part, so that the static part is cached. The `claude_code` preset has its own caching field: `excludeDynamicSections: true` moves per-session context into the first user message, which improves prompt-cache reuse across machines.

```typescript
import { query, SYSTEM_PROMPT_DYNAMIC_BOUNDARY } from "@anthropic-ai/claude-agent-sdk";

const result = query({
  prompt: "Answer the ticket",
  options: {
    systemPrompt: [staticInstructions, SYSTEM_PROMPT_DYNAMIC_BOUNDARY, perRequestContext],
  },
});
```